Not all registered Enterprise Frontier Safeguards (EFS) storage is held by customers; an organization may hold storage of its own. The Admin API's External Storage listing, `GET /v1/organizations/external_storage`, can match that self-held storage through the same filter that selects customer buckets by user profile ID. The way to ask for it is to leave an entry empty in `user_profile_ids[]`.